Choosing cache breakpoints by hand is optional on the Claude API. One route leaves placement to automatic caching. The other has Claude Code edit the existing code after a single instruction:

```text
/claude-api add prompt caching to this integration
```

On Anthropic's own measurement code, the result was a breakpoint on each of the two latest user turns plus another on the system block, three in total. The component doing that work ships with Claude Code and is known as the Claude API skill.